An engineer at a telecom provider tries to verify the field-technician plugin by resending the build that is already live. The idea is that a success response would prove the build passed its content scan and leave a record of the check.

It does neither. In the Claude Enterprise Plugins API, `POST /v1/organizations/plugins/{plugin_id}` chooses the version members are served. If the plugin is already pinned (fixed to a chosen version) and no version is waiting, sending the already-served version changes no field, records no event and skips the scan check.

The call still has an effect: it sets the pin through the API, which no field shows. Saves in claude.ai then stop changing the served version until someone chooses a version there or a publish into the plugin goes through. To inspect the plugin, read it with `GET /v1/organizations/plugins/{plugin_id}`, which returns `content_scan`.